**Q: I exported `ANTHROPIC_API_KEY` like I always do. Will `AnthropicGoogleCloud` pick it up?**

It won't. The `AnthropicGoogleCloud` client in the Anthropic Python SDK, which reaches Claude Models on Google Cloud (Anthropic managed), authenticates with Google credentials only. It never reads these three environment variables:

- `ANTHROPIC_API_KEY`
- `ANTHROPIC_AUTH_TOKEN`
- `ANTHROPIC_BASE_URL`

Setting them has no effect on this client. Give it a Google credential: a `token_provider` callable that returns a GCP access token, a `google.auth` Credentials object passed as `credentials`, or Application Default Credentials, for example after running `gcloud auth application-default login`. If you were relying on `ANTHROPIC_BASE_URL` to redirect traffic, use this client's own setting, which is the `base_url` argument or the `ANTHROPIC_GOOGLE_CLOUD_BASE_URL` environment variable.